A translation agency's developer has an agent draft product manuals, and he wrote a timer that posts "keep going" every minute for fear the agent will stall between drafts.

With an outcome in Claude Managed Agents (beta, header `managed-agents-2026-04-01`), the timer has no job. An outcome is a description of the finished result plus a rubric that a grader scores it against, sent as a `user.define_outcome` event. The agent begins as soon as it receives that event and carries on by itself, revising until it succeeds or uses up its iterations (`max_iterations` defaults to 3 and tops out at 20).

Steering remains possible. If a project manager notices halfway through that the manual should use British spelling, the app can send a `user.message` event to direct the work in progress. Such messages are optional, and the loop runs without them.